One line in a web-hosting company's PHP plugin reads `$message->parsedOutput()->email`, written on the assumption that an object always comes back from Claude. The plugin uses structured outputs, the Claude Platform feature that makes replies follow a schema, with a `ContactInfo` class passed as `outputConfig: ['format' => ContactInfo::class]`. In the Claude PHP SDK, `parsedOutput()` has more than one possible return value: a typed instance of the class on success, and `null` or an error array when parsing fails.

The type should be narrowed with `instanceof` before any field is read:

```php
$contact = $message->parsedOutput();
if ($contact instanceof ContactInfo) {
    echo $contact->email;
} else {
    // null or an error array: parsing failed
}
```

Testing only for `null` would let an error array through, whereas the `instanceof` check excludes both failure values.